Managed Agents is the API on Claude Platform that supports outcomes, the feature in which a session is given a definition of finished work and iterates toward it under a grader's feedback. The API itself carries beta status. Its support for outcomes covers all models rather than a subset. An outcome begins when the developer sends a `user.define_outcome` event to a Managed Agents session:

```json
{
  "type": "user.define_outcome",
  "description": "Build a DCF model for Costco in .xlsx",
  "rubric": { "type": "file", "file_id": "file_01..." },
  "max_iterations": 5
}
```